# Components of the Observability Agent in claude-cookbooks

The Observability Agent is recipe 02 among the Claude Agent SDK recipes in Anthropic's `claude-cookbooks` GitHub repository. Its design is recorded in the file `claude_agent_sdk/observability_agent/architecture_diagram.md`, which names each component and the links between them.

At the top of the architecture is the user, who talks to one component only: the agent. From the agent, the design splits into two branches.

**The tools branch.** A node labelled "Tools" groups two capabilities. One is WebSearch. The other is Read, labelled "Read Files" in the diagram, which is for reading files. These two are the only tools that the architecture diagram shows apart from the GitHub connection.

**The GitHub branch.** The agent also connects to a GitHub MCP Server, the component that handles the agent's requests for GitHub data. This branch is the longer one. The GitHub MCP Server leads to a Docker container, and the Docker container leads to the GitHub API. The agent makes its connection to the MCP server via Docker.

Counting links shows the difference in depth between the branches. WebSearch and Read each sit two links from the agent, first to Tools and then to the individual tool. The GitHub API sits three links away: agent to GitHub MCP Server, server to Docker container, container to API. No link in the architecture diagram joins the agent straight to the GitHub API, and none joins the user to anything other than the Observability Agent.